**Mid-task messages in Cowork telemetry**

Partway through a Cowork task, Claude can write to the user through a message tool, perhaps to display a code snippet. Whether that message gets its own model response record in OpenTelemetry monitoring (Team and Enterprise plans) depends on capture: without captured response text, no such record exists. With it, and on Claude Desktop version 18.19841.0 or newer, the message arrives as an additional `assistant_response` event. Its `response` attribute holds the message, and its `tool_use_id` links it to the `tool_result` event of the same call.